Five mandatory pre-checks come before any routing when the Realize Plugin for Claude investigates a struggling Realize campaign. Once those are done, a problem that began with something breaking on a particular date is sent to RCA. The component that follows this procedure, for campaigns that underperform or suffered a discrete performance event, and then prescribes fixes, is optimize-campaign.